Lena has decided on three helpers for her Claude Code project, one for general review, one for security and one for tests, but she doesn't know where their definitions belong. These helpers are subagents, specialized Claude instances that run in parallel. The subagent templates reference of the claude-automation-recommender skill, in Anthropic's claude-code-setup plugin, places them in the `.claude/agents/` directory, with one Markdown file for each agent:

```
.claude/
└── agents/
    ├── code-reviewer.md
    ├── security-reviewer.md
    └── test-writer.md
```

In this layout each file carries the agent's name followed by the `.md` extension. Lena creates the `agents` folder inside `.claude` and adds a separate file for each of her three subagents.